Grey boxes in Claude's screenshots marked fields recognized as holding a password, a one-time code, card details or a Social Security number, and the page text omitted the same fields. Claude Desktop v6.28899.2 introduced this on 2026-11-19 for third-party (3P) deployments. Some fields can go unrecognized, and numbers printed on the page itself remain visible in screenshots. The masking belonged to Cowork's built-in browser, keyed as `builtinBrowserEnabled`.